Emphasis stops working when it is applied to everything on a page, so lesson documents reserve it for a handful of critical moments. A warning such as "do not resolve the debate yet" qualifies, as does a point where something must be collected before the class moves on, or the single move that makes or breaks a phase. Claude is given this instruction by the output contract of `k12-lesson-plan-creation`, the lesson-planning skill included with Claude for Teachers.